How far can a cost forecast be trusted? The builder of a chess-commentary app on the Claude API uses projected costs to decide which model and effort combinations are worth an eval run, and assumes the forecasts lean only one way.

Measured projections in model × effort searches have missed in both directions. In one case, a candidate was projected from the token profile of an incumbent running at higher effort, and the figure read 2.8× too high. Such a mismatch overstates cost by roughly the effort ratio, and the effort-matched projection reversed the verdict to cheaper than the incumbent. In the other direction, early projections in one program ran about 2× optimistic, and optimistic projections prune too few cells. The builder should multiply each tier's token prices by a profile measured at the candidate's effort, never relying on priors alone.